**Creating an eval and improving an app against it in Claude Code**

For a Claude-powered app that has no eval set yet, Claude Code can build one through `/claude-api build-eval`. For an app that does have an eval, Claude Code can improve it in repeated rounds measured against that eval through `/claude-api hillclimb`, which depends on the eval being there already. The minimum version for both workflows is v2.1.259, and they are part of the bundled `/claude-api` skill.